**Letting the AWS credential chain authenticate a Java client for Claude**

Java code that should use the default AWS credential provider chain to reach Claude on Amazon Bedrock builds an `AnthropicClient` and sends a `MessageCreateParams` object through `client.messages().create(...)`. With Claude Opus 4.6 or another model numbered 4.6 or lower, keep the SDK pinned to an earlier version: the latest one defaults to API version `2026-10-21`, which can cause a 400 error. The piece passed to the builder's `backend` method is `BedrockBackend.fromEnv()`.

```java
import com.anthropic.bedrock.backends.BedrockBackend;
import com.anthropic.client.AnthropicClient;
import com.anthropic.client.okhttp.AnthropicOkHttpClient;
import com.anthropic.models.messages.Message;
import com.anthropic.models.messages.MessageCreateParams;

void main() {
    AnthropicClient client = AnthropicOkHttpClient.builder()
        .backend(BedrockBackend.fromEnv())
        .build();

    MessageCreateParams params = MessageCreateParams.builder()
        .model("global.anthropic.claude-opus-4-6-v1")
        .maxTokens(256)
        .addUserMessage("Give me a word that rhymes with cloud.")
        .build();

    Message message = client.messages().create(params);
    IO.println(message.content());
}
```